**Worked example: EPS inputs for tickers D and DUK**

The S&P Global plugin's `earnings-preview-single` skill (anthropics/financial-services repository) illustrates its Phase 3 competitor files with sample rows for tickers D and DUK. Here D is treated as the subject of the earnings preview and DUK as a peer.

**Step 1: collect history.** Both tickers get the same treatment. Claude requests quarterly diluted earnings per share (EPS) through `get_financial_line_item_from_identifiers` with `diluted_eps`, `period_type="quarterly"` and `num_periods=8`. It also pulls 12 months of prices from `get_prices_from_identifiers` with `periodicity="day"` and the latest value from `get_capitalization_from_identifiers` with `capitalization="market_cap"`.

**Step 2: collect estimates.** Calling `get_consensus_estimates_from_identifiers` with `period_type="quarterly"` and `num_periods_forward=4` returns consensus mean EPS for the next four quarters. A saved row in `consensus-eps.csv` looks like this:

```
ticker,period,consensus_mean_eps,num_estimates,source
D,Q4 2025,0.88,12,get_consensus_estimates_from_identifiers(identifier='D',period_type='quarterly',num_periods_forward=4)
```

The last column records the exact MCP function call behind the figure. Every Phase 3 CSV has that column. In `prices.csv` it repeats unchanged on all rows from one call so that it is always available, and D's prices would be listed before DUK's.

**Step 3: sum for NTM.** NTM means Next Twelve Months. The sample estimates for D are 0.88, 0.72, 0.91 and 1.05 for Q4 2025 through Q3 2026, so NTM EPS is 0.88 + 0.72 + 0.91 + 1.05 = 3.56.

**Step 4: choose LTM quarters.** LTM means Last Twelve Months. The P/E Currency Rule takes each company's own four most recent reported quarters from `peer-eps.csv` instead of one calendar window for everyone. Suppose DUK has reported Q4 2025 while D has reported only through Q3 2025: DUK's LTM EPS includes Q4 2025. The report's appendix lists the four quarters behind each P/E.